Accountants using a bookkeeping product expect a spreadsheet at month's end, and the product's agent has always produced one. When the developer recreates that agent on a self-hosted Claude Managed Agents server with the same configuration, the server refuses it.

The configuration names `xlsx`, one of the prebuilt skills of the hosted service. Those skills are `docx`, `pdf`, `pptx` and `xlsx`, and none is available on a self-hosted server. An agent that names any of them is refused.

The way around it is to supply the skill as a custom skill, meaning one that the team uploads itself. The developer takes the skill's source from https://github.com/anthropics/skills, uploads it to the self-hosted server as a custom skill, and has the agent use that custom skill in place of the prebuilt `xlsx`. The same steps apply to `docx`, `pdf` and `pptx`.